Two requests reach a developer at a podcast-hosting company on the same morning. Accounting wants to know how many tokens the company consumed and what they cost. The head of engineering wants to know how the team uses Claude Code. Both sound like reporting, and he is unsure whether one API answers them.

Claude Platform splits these between two similarly named offerings. The Usage and Cost Analytics API reports token usage and cost, for either a Claude Console organization (building with the Claude API) or a Claude Enterprise organization (Claude apps such as claude.ai). That one answers accounting. The Analytics APIs report either Claude Code use or how people use Claude in Claude Enterprise, so they answer the head of engineering. A later question about how staff use claude.ai in an Enterprise organization would also go to the Analytics APIs. He obtains a credential first, then calls each API for its report.